**When Claude may send Microsoft 365 messages with nobody confirming**

A Claude Code routine, or a cloud scheduled task set to "Automatically approve," might send an email or post in Teams with no person approving it beforehand. So might Claude working in "Automatically approve" mode. This applies to some scheduled tasks, and it depends on how the organization configured the Microsoft 365 connector: Claude may skip asking when an admin has set the write tool in question to Always allow.